Versions of the Claude API's web fetch tool add features cumulatively. `web_fetch_20250910` is basic fetch. `web_fetch_20260209` and later support dynamic filtering, where Claude runs code to filter fetched content, on Claude 4.6 and later models and Claude Mythos Preview. From `web_fetch_20260309`, the optional `use_cache` parameter is accepted, and from `web_fetch_20260318`, the optional `response_inclusion` parameter. Microsoft Foundry deployments hosted on Azure support only `web_fetch_20250910`, so none of the three later features is available there.